**Renaming a command without moving files**

Bastian publishes a Claude Code plugin called `my-plugin`. Users invoke its review instructions as `/my-plugin:review`, and he wants a more distinctive command while leaving the folder layout alone.

A skill in a plugin's `skills/` subdirectory is namespaced by the plugin: the command has the plugin prefix, a colon, and a last segment. That last segment comes from the directory name unless the frontmatter `name` replaces it. In `my-plugin/skills/review/SKILL.md` he sets:

```yaml
---
name: fancy
description: Reviews the current changes
---
```

The command becomes `/my-plugin:fancy`. Only the last segment changes, and `name` leaves the plugin prefix in place. The bare `/fancy` also invokes the skill, unless another command already uses that name. Since Bastian can't know which commands his users have, he writes the full `/my-plugin:fancy` in his instructions.